**Q: I was told that if I push a Claude Code conversation to the background with `←`, its process hangs around forever, even when idle. Is that right?**

It was right before Claude Code v2.1.214. A session backgrounded with the `←` key or the `/background` command used to keep its own process, and the background service, running indefinitely.

Version 2.1.214 changed that for a backgrounded session left idle with nothing running: Claude Code stopped its process, the same treatment that any other idle background session got. The condition matters, because the change covered only sessions that were idle and had nothing running. Background sessions are listed in agent view, the research-preview screen opened with `claude agents`.